CSS Grid and flexbox suit different card layouts, according to Anthropic's article "Build responsive web layouts" (October 10, 2025). Grid works better for two-dimensional layouts, where precise control over both rows and columns is needed. The article advises it when cards must align in both directions or when items should automatically fill available space with `auto-fit` and `minmax()`. Flexbox excels at one-dimensional layouts, where cards should wrap naturally based on the available width.